**Q: Publishing a new version of a skill is a create, so I need `skills.create`, right? And `skills.delete` to drop an old version?**

Neither guess is right on Claude Models on Google Cloud (Anthropic managed). Creating or deleting a skill version needs the IAM permission `skills.update`, which authorizes:

```
POST /v1/skills/{skill_id}/versions
DELETE /v1/skills/{skill_id}/versions/{version}
```

The other two permissions apply to the skill itself. `skills.create` covers only `POST /v1/skills`, and `skills.delete` covers only `DELETE /v1/skills/{skill_id}`.

If a version route returns an HTTP 403 error for a missing permission, `skills.update` is the one to check. The predefined roles Admin (`roles/claude.admin`) and User (`roles/claude.user`) hold all three permissions, so either role handles skills and their versions. Viewer (`roles/claude.viewer`) holds none of the three.